**Answering Linear issues without a database**

Getting a Claude agent's reply back to the right Linear issue does not require a database or a mapping table. The routing details (`linear_session_id` and `linear_org_id`) can travel in the `metadata` of the Managed Agents session that is created when Linear sends an `AgentSessionEvent`. Once the `session.status_idled` webhook reports that the run has finished, the server retrieves the session, reads that metadata and calls `createAgentActivity` to reply. This stateless design is the Linear × Claude Managed Agents bridge, found under `managed-agents/linear` in anthropics/claude-quickstarts on GitHub.